TopCounsel by The L Suite is a plugin listed in the Claude marketplace. Its tagline reads "Outside Counsel recommendations from Inhouse Counsel", which means that the recommendations about external lawyers come from lawyers who work inside companies. The plugin helps a user find the right outside counsel for a specific matter, and it bases that help on insights and rankings from The L Suite.